**Q: My plan is to cite-check the authorities marked `verify` first when I get a review from the privilege-log-review skill. Is that the right order?**

Yes. The privilege-log-review skill in the litigation-legal plugin of Anthropic's claude-for-legal repository says that citations tagged `verify` carry higher fabrication risk and should be checked first. Two of its source tags fall in that group: `[web search — verify]` for web-search citations and `[model knowledge — verify]` for citations recalled from training data. The skill also tells Claude never to strip or collapse the tags that record where each authority came from. Its reason is that they are the reviewing attorney's signal about which authorities to re-confirm before service.